**My understanding is that the Code with Claude conduct rules deal only with harassment, not things like vaping or drinking. Is that right?**

No, the rules go further. The Code with Claude Code of Conduct treats smoking or vaping in areas not designated for it as unacceptable, along with having open alcohol containers outside designated areas or being excessively intoxicated. Possession of any illegal substance is also unacceptable, as is destroying or vandalizing personal property, venue property or conference materials. The list further covers any unlawful act, behavior that violates venue rules or instructions from conference staff, and unauthorized photography, recording or streaming of sessions marked as confidential.